`SkillRegistry` lives in `skills.py`, a module of the `commerce_common` package in Anthropic's GitHub repository anthropics/commerce-agents. It has two jobs: loading `SKILL.md` directories and rendering the prompt index. Because `commerce_common` holds the mechanisms that both agent roles build on, the registry is common to the shopping agent for customers and the merchant agent for back-office staff.